**Why is the clear confirmation worded differently on this one automatic control?**

*On the Security posture page in claude.ai, my attestation is Failed, and a note says it isn't in effect because the check passes. The usual sentence about unloaded comments is missing.*

You have hit a special case. It applies when an attestation on an automatic control has the value Accepted risk or Failed and carries that note. Here the confirmation is the same whichever refusal message you got. It tells you that any comment saved with the attestation will be deleted and that clearing cannot be undone. The sentence "Clearing also deletes any comment that couldn't be loaded." is left out. For an accepted risk, the word "reason" replaces "comment."